`tool_results` decides what happens next in Anthropic's sample Python SDK agent loop for Claude's computer use toolset (`computer_toolset_20260801`). After Claude's turn has been stored as an assistant message, the helper `process_tool_calls(response)` runs the requested actions in order and fills `tool_results`. An empty value ends the loop. Otherwise all of the results travel back to Claude together in a single user message.

```python
messages.append({"role": "assistant", "content": response.content})
tool_results = process_tool_calls(response)
if not tool_results:
    return messages
messages.append({"role": "user", "content": tool_results})
```